**Domain expertise specialization**

Domain expertise specialization is the practice of having specialized agents carry deep domain context instead of loading all of it into one agent. Anthropic describes it in "Building multi-agent systems: When and how to use them," published January 23, 2026, for tasks whose domain context would overwhelm a generalist agent. A legal analysis agent might need extensive context about case law and regulatory frameworks, and a medical research agent might need specialized knowledge about clinical trial methodology.